Data retention exemptions affect setup on Claude Models on Google Cloud (Google managed). An exemption is Anthropic's authorization to use Claude Fable or Claude Mythos models under Legacy ZDR. When an organization has one that covers the Cyber Verification Program, its project doesn't need to opt in to Enterprise Frontier Safeguards (EFS, in beta). Whether a given exemption covers the program is a question for the organization's Anthropic account team.